A purchasing manager in Sacramento learns that her professional details appear in a database that sales teams use, and she wants to know how to have them taken out. If the database is Common Room's enrichment database, the README of the Common Room plugin describes her options.

It says that individuals whose data appears there have the right to request deletion from that database under applicable privacy laws. They can also ask to opt out of the sale of their data by submitting the Zoom Common Room data subject rights request form at https://zoom.us/dsar-form.

Because she is in California, a further route is open. The state's Delete Request and Opt-Out Platform (DROP), at https://privacy.ca.gov/drop/, takes a single deletion request that covers all registered companies, including Common Room.